# Fact Check: Five Claims About the Current Claude Models

**"Opus is the most expensive model in the lineup."** False. Base prices per million tokens (input / output) are $8 / $40 for Claude Fable 5.2, $4 / $20 for Claude Opus 5.6, $2 / $10 for Claude Sonnet 5.6, and from $0.10 / $0.50 for Claude Haiku 5.5.

**"All four share the same size limits."** True on the synchronous Messages API, where each has 128K max output alongside a 1M-token context window. Batches differ. The Message Batches API has a beta header, `output-300k-2026-03-24`, that permits up to 300k output tokens on Claude Opus 5.5, Opus 5, Sonnet 5.5, Sonnet 5, Haiku 5.5, Opus 4.8, Opus 4.7, Opus 4.6 and Sonnet 4.6. Haiku 5.5 is the only one of the four on that list, and the deprecated Claude Opus 4.5 is absent too.

**"The priciest model has the newest knowledge."** False. The reliable knowledge cutoff, the date through which knowledge is most extensive and reliable, is June 2026 for Fable 5.2 and Haiku 5.5, but October 2026 for Opus 5.6 and Sonnet 5.6.

**"Effort defaults to `high` everywhere."** False. On the Claude API only Fable 5.2 of the four defaults to `high`; the other three default to `medium`. Effort steers adaptive thinking, in which the model decides how much to think. All four use it, and it is always on for Fable 5.2, Opus 5.6 and Sonnet 5.6.

**"A prompt cache read is always 10% of input."** False. Ten percent of base input price applies to most models, but the rate is 5% on Opus 5.6, Opus 5.5, Sonnet 5.6 and Sonnet 5.5, and 2.5% on Fable 5.2, Mythos 5.2, Fable 5.1 and Mythos 5.1.